**Seeing `adds nothing to Read's default` when Claude Code starts**

If Claude Code starts up with a warning containing the words `adds nothing to Read's default`, it is pointing at a permission rule in a settings file. Removing that rule from the file is a fine response to the message. The rule in question is `Read(*)`, the name of the `Read` tool followed by a wildcard in parentheses.